**A gap at both ends of the Opus range**

Version order can mislead anyone checking which Opus models handle per-request, self-determined reasoning (adaptive thinking) under Azure hosting. The highest-numbered version, Claude Opus 5.6, is missing, and so are the two lowest, Claude Opus 4.6 and Claude Opus 4.7. The middle three are the ones that Microsoft Foundry (hosted on Azure) lists for Messages API use: Claude Opus 4.8, Claude Opus 5, and Claude Opus 5.5.